**Instructions and tools can move, effort is not listed**

A developer who already updates instructions with system messages and swaps tools with `tool_addition` and `tool_removal` blocks (a beta feature) might assume that effort can be changed just as safely. Availability on the Claude API is set separately for each cache-preserving form. The beta `mid-conversation-output-config-2026-07-01`, which lets a system message change `effort` without invalidating the prompt cache, has the shorter list. Three models fall in the gap, supporting the first two forms while not being listed for the third: Claude Mythos 5, Claude Fable 5 and Claude Opus 4.8.